**Giving the gateway's Kubernetes service account an IAM role**

To let Claude apps gateway pods on Amazon EKS invoke Amazon Bedrock and read AWS Secrets Manager, an operator following the AWS example needs two managed policies, a namespace and a role. The policies are built from `bedrock-invoke.json` and `secrets-read.json`, written earlier during IAM setup, and their ARNs are captured in shell variables:

```bash
BEDROCK_POLICY_ARN="$(aws iam create-policy --policy-name claude-gateway-bedrock-invoke \
  --policy-document file://bedrock-invoke.json --query Policy.Arn --output text)"
SECRETS_POLICY_ARN="$(aws iam create-policy --policy-name claude-gateway-secrets-read \
  --policy-document file://secrets-read.json --query Policy.Arn --output text)"

kubectl create namespace claude-gateway
eksctl create iamserviceaccount --cluster <your-cluster> --region "$AWS_REGION" \
  --namespace claude-gateway --name gateway --role-name claude-gateway \
  --attach-policy-arn "$BEDROCK_POLICY_ARN" \
  --attach-policy-arn "$SECRETS_POLICY_ARN" \
  --approve
```

Leave out the second policy if the Kubernetes Secrets are created another way. The result is a role named `claude-gateway` bound to the `gateway` service account, the setup known as IRSA (IAM Roles for Service Accounts).